Ports `60080–60089` are the default proxy port range in Anthropic Sandbox Runtime (srt) on Windows, and loopback destinations in the configured range are permitted by one filter. A BLOCK filter covers any connect made with the token of the `srt-sandbox` account, AppContainer processes started under it included. Installing with `--allow-loopback` adds a further PERMIT, for loopback on every port but one; without that flag it does not exist. These two or three rules are machine-wide Windows Filtering Platform (WFP) filters, placed at each of `FWPM_LAYER_ALE_AUTH_CONNECT_V4/V6`.